Adding and updating a Claude Tag Bundle credential use the same HTTP method, and only the path tells them apart. A new credential goes to `POST /credentials`, a change goes to `POST /credentials/{credential_id}`, and both return the credential. Reading works in parallel: `GET /credentials` gives a paginated list and `GET /credentials/{credential_id}` gives one. Removal is `DELETE /credentials/{credential_id}`, whose response has the ID in `bundle_credential_id`. In the beta Claude Tag API, for Claude Enterprise organizations only, every one of these paths follows `https://api.anthropic.com/v1/organizations/claude_tag/bundles/{bundle_id}`.